The S&P Global plugin for Claude has four included components. One is a connector called Spglobal, which connects to kfinance.kensho.com. The other three are skills: `earnings-preview-single`, which writes an earnings preview for one company; `funding-digest`, which makes a one-page slide on recent funding rounds; and `tear-sheet`, which generates company tear sheets.